Before hand-writing schemas for running shell commands, editing files and fetching pages, Dmitri, who is building a coding agent, checks whether ready-made definitions exist.

The `tools` array of the beta Claude Messages API (`POST /v1/messages`) accepts custom tools (`BetaTool`) and also predefined tool types, each carrying a date as its version:

- Bash: `BetaToolBash20241022`, `BetaToolBash20250124`
- Code execution: `BetaCodeExecutionTool20250522`, `BetaCodeExecutionTool20250825`, `BetaCodeExecutionTool20260120`, `BetaCodeExecutionTool20260521`
- Computer use: `BetaToolComputerUse20241022`, `BetaToolComputerUse20250124`, `BetaToolComputerUse20251124`
- Text editor: `BetaToolTextEditor20241022`, `BetaToolTextEditor20250124`, `BetaToolTextEditor20250429`, `BetaToolTextEditor20250728`
- Memory: `BetaMemoryTool20250818`
- Web search: `BetaWebSearchTool20250305`, `BetaWebSearchTool20260209`, `BetaWebSearchTool20260318`
- Web fetch: `BetaWebFetchTool20250910`, `BetaWebFetchTool20260209`, `BetaWebFetchTool20260309`, `BetaWebFetchTool20260318`

For his three needs, Dmitri looks at the bash, text editor and web fetch types and picks a dated version of each. The dates differ by family: 20260309 exists for web fetch but not for web search, and memory has a single version.